**Replacing or rewriting `ProxyCommand` for Claude Desktop SSH**

A jump host, the machine between your computer and the remote one, may ask for a password or code when Claude Desktop reaches it through a `ProxyCommand`. Open `~/.ssh/config` on your computer and pick one of two fixes. To keep `ProxyCommand`, make its command `ssh -W %h:%p <jump host>`, with plain `ssh` instead of an absolute path, and relocate options like `-i` or `-o` to the `Host` entry for the jump host. To drop it, put `ProxyJump <jump host>` in place of that line. Either fix also answers the message `Change how you reach <host>’s jump host`.